Staff at a hardware store chain ask an in-aisle assistant about products, and every question travels with a long cached catalog. The developer's growth monitor adds all tokens into one number and raises alarms that don't line up with actual 429 errors from the Claude API.

The monitor should follow the counting rules of ramp limits, which cap how fast an organization's token usage on a model can grow. They treat prompt caching the way the cache-aware input tokens per minute (ITPM) limit does:

- `cache_read_input_tokens` (read from the cache) don't count.
- `cache_creation_input_tokens` (written to the cache) count.
- `input_tokens` (uncached, after the last cache breakpoint) count.

Writing a new catalog to the cache therefore counts, while reading it doesn't. Input and output tokens are counted separately, so the monitor needs two series per model. Ramp limits can apply to any model.